An event's index and leaf bytes must stay unchanged each time a previously verified Access Transparency event is read again (transparency log beta, Compliance API). No event may lose the index it had, and while the organization is enrolled none may newly appear without one. Events served with no index on your first run are pre-log history. A run that re-reads only recent events re-checks only those, so covering older events means verifying your saved copies again.